**`/claude-api user-profiles` in Claude Code**

The `/claude-api user-profiles` command is one of two ways to get started with user profiles, the opaque IDs that a platform building on Claude assigns to its end customers. Run it in the latest version of Claude Code:

```
/claude-api user-profiles
```

The other starting point is Anthropic's user profiles guide. A developer can begin from either one.